**What the auto mode classifier does not judge**

The auto mode classifier in Claude Code reviews most actions for danger and flags the dangerous ones. It never judges whether the code is actually correct. Running a task in auto mode therefore leaves the verification bar exactly where it was, and the work needs the same checking it would have needed otherwise. The height of that bar depends on how unsupervised the run was: a run that nobody watched needs a more serious check than one you followed closely.